**Q: My shell has a custom PATH and I run Claude Code through Bedrock. Do background sessions lose all that once they're detached from my terminal?**

They keep it. A Claude Code background session, one that runs without a terminal attached and appears in agent view (`claude agents`, a research preview), runs with the `PATH` of the shell you dispatched it from. The commands it runs therefore find the same tools your terminal finds.

The session also keeps these values from that shell:

- The cloud provider selection, such as `CLAUDE_CODE_USE_BEDROCK` or `CLAUDE_CODE_USE_VERTEX`
- The `ANTHROPIC_DEFAULT_*_MODEL` aliases
- Any `CLAUDE_CODE_EXTRA_BODY` override you exported there

Gateway variables such as a shell-exported `ANTHROPIC_BASE_URL` are different: they reach a background session only under narrower conditions, so they belong in a settings file's `env` block.